**Q: I look up records with the exact string Claude passes to my tool. Anything to watch when going from Claude Sonnet 4 to Claude Sonnet 5.6?**

Watch for trailing newlines. On Claude Sonnet 5.6, string values in tool input keep them, which is a change from Claude Sonnet 4. A value that ends in a newline won't equal the same text without one, so review any code that needs an exact match, including your lookup.

Escaping is the other difference. Tool call arguments can be escaped differently than on Claude Sonnet 4, Claude Sonnet 4.5 or Claude Haiku 4.5. Read them with a standard JSON parser, and compare the parsed values rather than the raw text.